**One of our researchers says Claude Science used to run code on her laptop and thinks an admin flipped something. Can I check whether that setting was touched?**

Yes. Query the Compliance API with `GET /v1/compliance/activities` and go through the `ClaudeOrganizationSettingsUpdated` activities, which record changes to organization settings. In each activity's `updates` array, look for an entry whose `type` is `claude_science_local_execution_enabled`.

That type records a change to the organization setting that lets members have Claude Science run code on their own computer, in the Claude desktop app's virtual machine. The entry's optional `previous_value` and `current_value` fields, each a boolean or null, show the change. Cloud execution is logged separately as `claude_science_cloud_execution_disabled`, which concerns Anthropic-hosted cloud environments rather than a member's computer.